**Q: Anthropic cited 1.2 million sessions and more than 600,000 organizations for Claude Cowork. So that's total usage over those three weeks?**

No, those are counts from a sample. Anthropic's May 2026 Claude Cowork usage study was rate-capped, meaning it collected a fixed maximum number of sessions per hour instead of a fixed percentage of traffic. For that reason, Anthropic states that the sampled session and organization counts reflect neither total Cowork usage nor its growth. The cap has a second effect: usage during the busier hours of the day is somewhat underrepresented compared with usage during quieter hours. Every number in the report, which covers May 11–31, 2026, should be read as a share of sampled sessions.